**Q: I'm writing the business case for running Claude at low effort first and escalating failures to higher effort. I planned to pitch it as an accuracy improvement. Good framing?**

Pitch it as a cost saving instead. In Anthropic's coding runs, the pattern held or only slightly beat the pass rate of running everything at the higher effort setting, and the benefit was paying a little over half as much. The lift is not the reason to adopt it.

Two items belong on the cost side of your case. The first is the checker itself, meaning the tests or validator that identify failures. The second is time: a task that fails its first attempt runs twice, which doubles its wall-clock time. If response time matters to your users, report seconds alongside dollars.